**Choosing among five ways to reduce hallucinations**

A hallucination, or unsupported answer, is an answer that the supplied document doesn't back up. Claude Academy's Introduction to Evals course lists five standard ways to make such answers rarer when a Claude model works from a document. The first three are the basic steps.

| Technique | What you do |
|---|---|
| Let it say "I don't know" | State in the prompt what to return when the document lacks the answer, such as `null`. |
| Quote before answering | Have the model extract the supporting sentence first, then answer from that sentence. |
| Cite back to the document | After answering, the model finds a quote for each claim and retracts any claim without one. |
| Add a verification pass | Send a second request that checks the answer from the first request. |
| Restrict outside knowledge | Instruct the model to answer from the document alone and omit what it learned in training. |

The failed eval cases should drive the choice. If the model fills in a field for documents that contain nothing relevant, defining the "I don't know" response closes that gap directly. If each answer should match a sentence in the document, ask for the quote first. Either one adds only a line or two to a prompt that already exists.

Quoting and citing differ in order. Quoting happens before the answer and shapes it, while citing back happens afterward and removes unsupported claims, which leaves a person able to check every claim that remains. The verification pass is the one technique that calls for a second request. All five make unsupported answers rarer without promising to remove them, so rerun the eval after applying any of them.